**Stored-record contracts**

Stored-record contracts are those contracts in the Claude for Manufacturing plugin that are not handoffs between two skills. Their consumer is a live dashboard, which a later run rebuilds from the rows that earlier runs wrote, per `shared/live-dashboard.md`. They follow the same rules as the plugin's other contracts, with one addition: every write is keyed, so a re-run overwrites its own row and never adds a second.